Aisha's test asks for an order count, and she expects `42`. Her agent answers "There are 42 open orders," which her comparison marks wrong. On unanswerable questions it writes an apology that she cannot match against anything.

The evaluator prompt in the Claude Cookbook "Tool evaluation" notebook (published September 10, 2025; Python, `claude-sonnet-4-6`) sets strict rules for the final answer, which must be concise, address what was asked and sit inside `<response>` tags:

```
- If you cannot solve the task return <response>NOT_FOUND</response>
- For numeric responses, provide just the number
- For IDs, provide just the ID
- For names or text, provide the exact text requested
```

Under these instructions, the correct form for Aisha's question is `<response>42</response>`. A task that the agent cannot solve is to be reported with the fixed marker `NOT_FOUND`. The bare format matters because the notebook compares answers by exact string match.